**Time estimates from Claude Opus 5.6**

Time estimates are available from Claude Opus 5.6 without any prompt changes: the model can say how long its own work will take. The question can cover one task or a whole roadmap. Treat the figures as rough, and note that they usually assume the model itself does the work. When people will carry out the work, state that in the prompt.